Rafael consults for two clients and keeps the definitions of his connected servers in two separate files, one shared and one per client. Merging them by hand before each session annoys him. He also once started a sign-in flow for the wrong server and wanted a quick way out.

Claude Code version 1.0.73 addressed both problems for MCP servers, the servers Claude Code connects to through MCP configuration. The `--mcp-config` flag gained support for multiple config files, listed one after another:

```bash
claude --mcp-config file1.json file2.json
```

Rafael can pass his shared file and his client file together without combining them. The same release let users press Esc to cancel MCP OAuth authentication flows, so when he begins signing in to the wrong server, Esc cancels the flow.